Editing only the incoming release's files is the usual rule for extra upgrade work in self-hosted Claude Managed Agents, but rerouting the Kubernetes dispatcher (the sandbox manager) breaks it. On an upgrade from 0.16.0 or earlier, with the dispatcher stopped, a new proxy or address is recorded twice and applied once, using the chart of the release that is running. A `.spec.replicas` conflict at that point must be resolved. The two places to record the settings are the sandbox values file of the old release and that of the new one.